**Code review: one TTL for three Claude Opus 5.5 workloads**

A pull request applies the same prompt cache marker to three Claude API workloads on Claude Opus 5.5, each with its own prefix:

```json
"system": [
  {"type": "text", "text": "<large shared prompt>", "cache_control": {"type": "ephemeral", "ttl": "1h"}}
]
```

The `ttl` field sets how long the cached prefix survives: 1 hour here, 5 minutes when omitted.

**Coding agent loop, a new turn every 40 seconds: remove `ttl`.** Turns begin less than 5 minutes apart and generate quickly, so each one renews a 5-minute entry and it stays warm while the loop runs. The longer TTL contributes only its 2× write price.

**Support chat, replies often about 20 minutes apart: keep `ttl`.** Gaps of 5 to 60 minutes are the one range in which the 2× write earns its cost. The same reasoning would apply to an agent whose side-task or long generation puts more than 5 minutes between reads.

**Report job, run every three hours: the marker does not bridge the gap.** An entry under either TTL has expired by the next run. Decide between re-warming the cache on a schedule and accepting a cold miss each time.

**Cost estimate in the description: correct the read price.** It assumes 0.1× base input, but reads on Claude Opus 5.5 cost 0.05×, as on Claude Opus 5.6, Claude Sonnet 5.6 and Claude Sonnet 5.5. Claude Fable 5.2 / 5.1 and Claude Mythos 5.2 / 5.1 read at 0.025×, and 0.1× applies to the remaining models.

**Benefit worth adding.** For most models on the Claude API, cache reads do not count toward input-token rate limits (Haiku 3.5 is the documented exception). The support chat's extra hits can therefore improve effective throughput as well as cost.